**Q: New to this. How do I upload a file to Anthropic's Files API from my iPhone app using `ClaudeLanguageModel`?**

You can't with this package. `ClaudeLanguageModel` belongs to Claude for Foundation Models, a beta Swift package that connects Claude to Apple's Foundation Models framework on iOS 27 and the other supported OS 27 releases. The Files API is among the features it does not provide, because Apple's provider protocol has no representation for it. If your goal is to show Claude a picture, that has its own path: for models whose capabilities include image input, pass the image through the framework's standard session API, and the package converts it to the Claude API's image format.